**Questions and answers: Zoom OAuth grant types and standards**

These answers follow the OAuth flows guide in the Zoom plugin, a Claude plugin for planning, building and debugging Zoom integrations that is kept in Anthropic's knowledge-work-plugins repository.

*Which standards does Zoom OAuth follow?*
The guide names three RFCs: RFC 6749 (OAuth 2.0 Authorization Framework), RFC 7636 (PKCE, Proof Key for Code Exchange) and RFC 8628 (Device Authorization Grant).

*Which grant type belongs to which flow?*
A grant type is the `grant_type` value in a token request, and each of Zoom's four flows has its own. Server-to-Server (S2S) OAuth uses `account_credentials`. User OAuth uses `authorization_code`. Device Flow uses `device_code`, sent in full as `urn:ietf:params:oauth:grant-type:device_code`. The Chatbot flow uses `client_credentials`.

*Are `account_credentials` and `client_credentials` the same grant type?*
They are separate values for separate flows. The first belongs to S2S OAuth and the second to the Chatbot flow.

*Does following RFC 7636 mean that every flow uses PKCE?*
It does not. PKCE is optional in User OAuth, and the guide lists it as not applicable to S2S OAuth, Device Flow and the Chatbot flow.

*Where does the state parameter fit?*
The guide recommends it for User OAuth. As with PKCE, it does not apply to the other three flows. An app that uses `authorization_code` is therefore the only one for which PKCE and the state parameter come up.